**The focus of the MCP Registry**

The MCP Registry, currently in preview, concentrates on two jobs: namespace authentication and metadata hosting. Namespace authentication ties a server name such as `io.github.username/server` or `com.example/server` to a verified GitHub account or domain. Metadata hosting means storing a description of each Model Context Protocol (MCP) server in the standardized `server.json` format. For security scanning of the actual server code, the registry relies on the broader ecosystem, namely package registries and downstream aggregators.